**`org:admin` as a federation token's only scope**

`org:admin`, when it is the only OAuth scope on a federation token, makes that token an organization-level credential for the Anthropic Terraform provider. The token still has a workspace tie, unlike a login with the same single scope. You can't pin that workspace, though, because a provider block using an organization-level credential may not set `workspace_id`. The tie has a practical effect on organization webhooks: the token can manage them only when its workspace is the organization's default workspace.